# Rates File Versus Setup File in Claude for Manufacturing

The Claude for Manufacturing plugin treats a commercial rate differently from a credential. Credentials are used opaquely and never shown. A burden rate has to be multiplied by hours and displayed, since `quote-build`'s cost-basis sheet and `daily-production-report`'s priced downtime read the real number. Labor rate, burden rate, margin rules and the derived downtime cost per hour are therefore stored, with limits on where.

Two files carry a `### Commercial rates` section. The `## Plant rates` file holds values:

```markdown
- **Labor rate:** confirmed 71.00/hr - given by Pat Doyle, 2026-10-02
```

The setup file, which a teammate may be shown, repeats the line with the value removed, so only the state is visible:

```markdown
- **Labor rate:** confirmed - on the rates page - given by Pat Doyle, 2026-10-02
```

A rate may live in an `MFG_*` environment variable or in the rates file and its private page. It never belongs in a file in a repo, a file copied between customers, or the setup file.

Each rate has exactly one of four states:

| State | Content of the rates file's line |
|---|---|
| Set in environment | Variable name only; the value is read at run time |
| Confirmed | Value, who gave it and the date, written only after an explicit yes on the approval draft |
| Placeholder | Value and assumption, marked "not confirmed" |
| Not set | Nothing to price on; named on the gaps list |

Display follows the audience. Internal artifacts (cost-basis sheets, internal margin lines, priced downtime) may use and show rates. Customer-facing artifacts, the readable setup summary, the config profile page, the gaps list of missing items, sample data and logs may not. A rate is echoed back once, in onboarding step 10's approval draft, so the plant can catch a typo, and is afterwards confirmed by name rather than value.